Honestly I'm nervous about letting an AI near my ad account. Could Claude start spending my Vibe.co budget without me noticing?

According to Vibe.co's Claude marketplace listing, it can't, because the spending steps require your approval. New campaigns are saved as drafts. Three actions always ask you to approve before anything goes live or spends money: publishing a campaign, resuming a campaign, and changing its budget. Access is limited as well. Vibe.co states that Claude only sees the advertisers your Vibe login can access, so an advertiser outside your login's reach is also outside Claude's. The listing sums these controls up as "You stay in control."